**Neither Workload Identity Federation nor CLI sign-in seems to fit our hosted reporting tool, which still uses a legacy Claude workspace key. It has no identity provider and doesn't run on anyone's laptop. Are we stuck?**

You have a third option: a personal key or a service account key. Those two Developer API key types replace a workspace key for code that is neither a workload with an identity provider nor something you run on your own computer. Choose by who runs the tool. A personal key acts as you and suits a tool that only you run. A shared or unattended workload should get a service account key, which keeps working when one person leaves. Ask an organization admin to create a service account key.